**Member in two groups, two different spend limits. Which applies? (Claude Enterprise)**

That depends on a setting you control. On a usage-based Claude Enterprise organization, the Multi-group spend limit setting, found under Spending defaults, decides whether the higher or the lower limit applies when someone belongs to several groups with different per-user monthly limits. Say a member is in both Engineering and Marketing and the two groups have different limits: the setting determines which of them governs that member. Two other rules still hold. An individual limit on the member always overrides group limits, whichever is higher, and the org-wide limit stays the hard ceiling.